**Q: New to this. An error mentions the "Claude Code config directory". Where is that, and is it always in the same place?**

By default it's `~/.claude`, a folder named `.claude` inside your home directory. It isn't fixed, though: if you set the `CLAUDE_CONFIG_DIR` variable, the config directory is no longer that default.

The location matters when Claude Code reports that it couldn't refresh your login because the disk holding the config directory is full. That message says `~/.claude by default`, so check whether `CLAUDE_CONFIG_DIR` is set before you delete anything. The space has to be freed on the disk that really holds the config directory.